A mobile developer copying a setup command notices that one flag has nothing after it. He wonders whether the secret was accidentally cut off, and where it ends up once he provides it.

The command adds Asana's V2 MCP server for the Asana plugin for Claude Code:

```bash
claude mcp add --transport http \
  --client-id YOUR_CLIENT_ID --client-secret \
  --callback-port 8080 \
  asana https://mcp.asana.com/v2/mcp
```

The empty flag is intended. According to the Asana plugin README, passing `--client-secret` with no value to `claude mcp add` makes Claude Code prompt for the secret and store it securely in the OS keychain, never on disk. He types the Client Secret from his Asana OAuth app at that hidden prompt, which is why the command is run in the terminal rather than inside a Claude prompt.